Running a group's operations and approving the specification are separate powers in the Model Context Protocol (MCP) project, and group leaders hold only the first. When a merge decision comes up and the leader is not a Maintainer, the leader handles it by working with Maintainers. The leadership experience still helps a later move up to Maintainer. This arrangement describes Working Group Leads and Interest Group Facilitators under the MCP Contributor Ladder, SEP-2148, dated 2026-01-15, whose Final text does not include changes made afterward.